**Reference: reading tool names in the Astravue App for Claude**

A tool is a named operation that an app makes available in Claude. In the Astravue App, tool names begin with the prefix `astravue_`, and the word after the prefix sorts them into families. The marketplace listing says that the tools span tasks, subtasks, dependencies, custom fields, statuses, tags, time tracking, saved filters and workspace members, and that they complement the Astravue workspace alongside the workflows a team already uses. Three families are shown here.

**The add family** covers dependencies, project members, tags on tasks and task comments:

```
astravue_add_dependency
astravue_add_project_member
astravue_add_tag_to_task
astravue_add_task_comment
```

**The bulk family** covers creating, updating and deleting tasks, plus creating tags:

```
astravue_bulk_create_tags
astravue_bulk_create_tasks
astravue_bulk_delete_tasks
astravue_bulk_update_tasks
```

**The create family** is the largest of the three, with eleven names:

```
astravue_create_checklist_item
astravue_create_custom_field
astravue_create_custom_field_option
astravue_create_filter
astravue_create_personal_task
astravue_create_project
astravue_create_space
astravue_create_subtask
astravue_create_tag
astravue_create_task
astravue_create_task_status
```

Tags illustrate how one subject runs across the families. A single tag has `astravue_create_tag`, several tags have `astravue_bulk_create_tags`, and attaching a tag to a task has `astravue_add_tag_to_task`. Tasks follow a similar pattern: the singular `astravue_create_task` is matched by the plural `astravue_bulk_create_tasks`, while subtasks and personal tasks each have a creation tool of their own.